**Q: I uninstalled a plugin that shipped an MCP bundle, and there are still files in `~/.claude/plugins/mcpb/`. Do I need to clear those by hand?**

No. That folder holds files extracted from plugins' MCP bundles. Whenever Claude Code deletes an uninstalled plugin's options and secrets, it also deletes the files extracted there from that plugin's bundles, as long as Claude Code v2.1.326 or later extracted them. The exception is a shared bundle: the files stay while another plugin uses an identical one.

Extracted files that you still find in the folder get cleaned up automatically after no session has used them for the `cleanupPeriodDays` period.